**When and how the MCP Inspector decides where credentials go**

One secret store serves an MCP Inspector process, and it is chosen once, at the moment it is first needed. For the web backend that moment is startup, while the CLI and TUI wait until first use. Left to itself, any client tries the OS keychain with a probe, and if the keychain can't be reached it announces a fallback on stderr. To skip the probe and name the store yourself, set the variable that ranks ahead of both steps, `MCP_INSPECTOR_SECRET_STORE`, to `keyring`, `file` or `memory`:

```bash
MCP_INSPECTOR_SECRET_STORE=file mcp-inspector --web
```